The Buildkite plugin on the Claude plugin marketplace contains official Buildkite skills that span six areas. In the order that its listing gives them, these are pipelines, migration, preflight, agent runtime, CLI, and API. According to the same listing, the skills are meant for Claude Code, Cursor, and other AI coding agents.